Notice that `client = Anthropic()` in Python takes no key as an argument. The line works because the SDK finds a credential on its own, for example the developer's CLI sign-in. That credential is one prerequisite for building a client for async tools, the Claude Managed Agents beta feature that lets a custom tool run while the agent gets new messages. The developer also has to be on the newest SDK release and have an agent environment ready.